Claude Managed Agents, Anthropic's platform for building agents, has three core resources: agent, environment and session. Anthropic's on-demand webinar "How to ship and scale agents with Claude Managed Agents" lists as its learning goal how to build and ship a production-grade agent using those three resources. In the workshop, participants define each of them while building an incident-investigator agent.